A memory-store mount error is one way a worker on a self-hosted Claude Managed Agents (beta) environment can fail the work item it claimed. The session then shows `idle`. To get another attempt, the work has to be queued again so that the next worker claim picks it up, and the event that does this is `user.interrupt`. The behavior is an exception: on a thread idle with `end_turn` or `budget_reached`, the same event changes nothing.